**Q: Fix pattern for remote video missing after a waiting-room transfer, Zoom Video SDK web?**

The Zoom plugin for Claude recommends a three-part pattern for the case where a customer moves from a custom waiting room into the main session and never sees the advisor's video:

1. Bind your event listeners once, and gate their logic by the current session mode.
2. On joining the main session, do both an immediate render pass over `getAllUser()` and a short retry or poll window for streams that become available late.
3. Handle the events `peer-video-state-change`, `user-added` and `user-updated`.

The causes that the plugin's guide considers likely include a listener race during the rejoin and attaching video too early. An advisor whose `bVideoOn` is false is simply not publishing video.